**A 503 error on an External Storage delete**

A 503 error from the Admin API, when you delete the External Storage (Anthropic's record) of a `draining` Amazon S3 bucket, signals that nothing changed; send the request later. The repeated refusals after removal has started are a different case. In Enterprise Frontier Safeguards (EFS, in beta), those retries, sent every few minutes, can run for about 30 minutes before the delete succeeds. A delete that is still refused after an hour should go to your Anthropic account team.